**User profiles, logins, context and transparency analysis: MSCI tool names**

User profiles, analysis context and measure detail appear in the names of three MSCI tools for Claude: `get_pci_user_profiles`, `get_pci_analysis_context` and `get_pci_measure_detail`. Logins, context and transparency analysis appear in three more: `get_tpm_logins`, `get_tpm_context` and `get_tpm_transparency_analysis`. A seventh tool, `get_pa_help`, has help in its name. These seven are all listed under the MSCI Connector in the Claude marketplace.